A consulting firm pulls Claude in Chrome conversations by hand whenever a manager asks, sometimes months after the work happened. Lately a few requests have come back without the messages people expected.

On-demand pulls leave too much time for data to disappear from the Compliance API. Retention can remove a conversation before anyone exports it. Users can also delete things themselves: once a user deletes a remote session (a side panel conversation that ran as Cowork in the cloud) or a chat, the API stops returning its message content.

The firm should replace the manual script with an export on a regular schedule that saves transcripts to its own storage. For this browser extension, the job covers the local session, remote session and chat endpoints, using a Claude Enterprise Compliance Access Key with the `read:compliance_user_data` scope.